**The git check on `.claude/settings.local.json` in Claude Code**

The git check tells Claude Code whether `.claude/settings.local.json` is your own file or repository-supplied. It runs only once the folder is trusted: you accepted the trust dialog for it or for a parent whose trust extends to it, or you're in a `-p` or SDK session, which counts as accepted. Until then, outside your configuration home (your home directory, or a directory whose `.claude` subdirectory is `CLAUDE_CONFIG_DIR`), the file's rules are held like project settings. After the check, rules from an untracked file, or one outside any git repository, apply even without trust for that exact folder.